**I have two Compose directories now, one per release of self-hosted Claude Managed Agents. For the rollback I only need to care about the old one, right?**

The new one needs attention first. Copy `.env` and `compose.config.yaml` out of the new Compose directory and keep them somewhere safe. Repeating the upgrade overwrites both files, and they might contain your only copy of a secret. After that, open the two files with the same names in the old Compose directory, the one where the stack ran before the upgrade, and make your rollback edits there. The old files are the starting point because the old server can't start with a setting from a later release.